**`fallback` blocks in conversation history**

A `fallback` block marks a handover from a refusing Claude model to a fallback model. The client-side refusal fallback middleware (beta) in the Claude SDKs removes these blocks from the history before it sends a request, which lets you store responses unchanged. A client without the middleware sends the blocks as they are, and the Claude API then needs a `server-side-fallback` beta.